Drivers type requests into a marina's parking-permit kiosk, and the backend only understands one thing: a call to its permit tool. On Claude Opus 4.8 the developer guaranteed that call by naming the tool as mandatory in every request.

That technique is forced tool choice, a `tool_choice` of `any` or `tool`. Claude Opus 4.8 and Claude Opus 5 accept it, but Claude Fable 5.2 returns a 400 error for both values. Two replacements exist:

- Set `tool_choice` to `auto`, state explicitly in the prompt that the permit tool must be called, and mark the tool `strict: true`.
- Use JSON outputs, and read the permit details from the JSON.

An organization with customer-managed encryption keys has neither strict tool use nor JSON outputs on Claude Fable 5.2. There, the kiosk keeps `auto` and the instruction, and its own code validates the tool input.